**Worked Example: A Threat Hunt in English on Artemis**

Artemis is a security platform built on Claude that lets analysts query data, hunt threats and build detections in English. The first two steps below come from Anthropic's case study; the later ones show other things an analyst can do by conversation.

**Step 1: Ask the question.** An analyst asks to see suspicious commercial VPN usage across the organization. No knowledge of SPL, SQL, KQL or any other domain-specific language is needed.

**Step 2: Follow up.** The analyst asks to review a detailed report. Artemis maintains context across the interaction, so the follow-up builds on the first request.

**Step 3: Build a detection.** The analyst can create a new detection, a check that flags suspicious activity, by talking it through with the platform.

**Step 4: Let the agents investigate.** When a detection fires, Claude-powered investigation agents take over. They formulate hypotheses, run queries across log sources, correlate the signals, and write a report with a severity assessment and a clear chain of reasoning. Expertise for each log type (Okta, AWS CloudTrail, Entra ID, Crowdstrike) is encoded into the investigation, whichever analyst is on shift.

**Step 5: Look closer.** The analyst can investigate a specific alert without writing in a query language.

The case study reports a 96% reduction in mean time to resolution, the average time needed to resolve an incident. It says multi-hour investigations were eliminated, with structured, evidence-cited attack reports and response options produced in under five minutes.